A founder of a small candle company handles her own advertising on Facebook and Instagram and would like help from an AI agent with the whole job, from planning through measurement. She already uses Claude and wonders whether someone has packaged this kind of expertise.

The Claude marketplace lists a plugin for this: Meta Ads Skills - Automations.app. It is made by Automations.app, not by Anthropic or Meta, and it bundles twelve AI agent skills for cross-platform Meta advertising. Each skill addresses a particular advertising task, such as `meta-ads-campaign-planning` for planning a campaign across Facebook and Instagram. To get it, she opens the plugin's listing at claude.com/marketplace/plugins/meta-ads-skills-automations-app and selects "Add to Claude", which opens in a new tab.